**Maintaining session state: environment variables and working directory**

Maintaining session state is a best practice for the Claude API bash tool (`bash_20250124`): the application keeps its bash session persistent so that environment variables and the working directory carry over from one command to the next. This Python list shows the effect when all three commands run in the same session:

```python
# Commands run in the same session maintain state
commands = [
    "cd /tmp",
    "echo 'Hello' > test.txt",
    "cat test.txt",  # The session is still in /tmp
]
```

The last command finds `test.txt` because the shell never left `/tmp`.